**A breaking change after Claude Sonnet 5.5**

Developers who move an app off Claude Sonnet 5.5 to its successor face a breaking change in how thinking, the model's reasoning ahead of an answer, is controlled: there is no way to switch it off. According to Anthropic's changelog of December 21, 2026, any request that skips up-front thinking needs updating before the move. The model with permanently enabled thinking is Claude Sonnet 5.6, whose API model ID is `claude-sonnet-5-6`.